# Exercise: sort a setup script's requests by credential

A script for a Claude Console organization calls the Claude Admin API with a Console Admin API key. **Allow API keys to perform sensitive actions** is on, so the default ban on API keys for sensitive actions (requests that change access, weaken protections, or move data) is lifted. Which steps can the key still not perform? Paths start after `https://api.anthropic.com/v1/organizations`.

```
1. POST /invites
2. POST /workspaces/{workspace_id}   with inference_data_privacy
3. POST /telemetry_destinations
4. DELETE /telemetry_destinations/{destination_id}/workspaces/{workspace_id}
5. POST /providers/google/projects/{project_number}/data_controls
```

## Solution

**Step 1 works.** With the setting on, a Console Admin API key can send invites, including for admins.

**Step 2 is blocked.** `inference_data_privacy` sets a workspace's External Storage or human review. The limit is the same when the field is sent at creation with `POST /workspaces`.

**Steps 3 and 4 are blocked.** The key can't add, change, or delete an OpenTelemetry destination, and it can't alter which workspaces a destination covers.

**Step 5 is blocked.** It sets encryption keys or buckets for Claude Models on Google Cloud (Google managed). The per-profile version, `POST /v1/user_profiles/{user_profile_id}/providers/google/data_controls`, is out of reach for this key too.

One cause explains all four blocked steps. A personal key is linked to a user and a service account key to a service account, while a Console Admin API key belongs to neither. The setting doesn't change that, so it opens only part of the sensitive actions to this key type. Send steps 2 to 5 with an access token that has the `org:admin` scope.